Dashboards that add one to a counter for every dropped-thinking entry on every Claude API response will show more breaks than really occurred. On models with preserved thinking, such as Claude Fable 5.1, a thinking block becomes invalid when the conversation before it is edited, and the application keeps sending that same block on later requests, where it fails each time. An accurate metric groups results by conversation and counts a dropped block only when it is new. The repeated reports that cause the inflation are the `input_transformations` entries returned in `drop_block` mode.